**Questions administrators ask about Claude Enterprise spend caps**

**If a member runs out mid-task, does the work finish later?**
No. Reaching a spend cap pauses the member's usage, and Claude Enterprise queues no work to run afterward. The pause should not be reported as an outage. It lasts until the limit resets with the new month or until a request for more is approved.

**Are the first numbers we choose permanent?**
They aren't. The organization ceiling (the monthly total for everyone), the group caps (per-member limits inherited through group membership) and the per-member overrides (limits for individuals) are set in organization settings and can be changed freely. A change takes effect from the point it is made.

**How do we keep caps consistent across many roles?**
Use the tier structure in the Claude Enterprise consumption guide rather than inventing one. It recommends sorting role types into light, standard and power consumption tiers before rollout, so that caps are assigned and adjusted the same way throughout the organization. When placing a role, remember that a session in Claude Code or Cowork consumes more than chat, which is the lighter surface.

**Must our platform team enter every override by hand?**
Where overrides multiply, the Spend Limits API can set them programmatically. It is part of the Claude Enterprise Admin API, which is in public beta.

**Does that API replace organization settings for group caps?**
No. Group caps stay in organization settings.